Half the rows in a meal-kit company's log table have a blank where each Claude call's identifier should be. The filled rows come from one-shot calls; the blank ones come from the streaming chat, plus one spot that read the value off a content block.

In the Anthropic TypeScript SDK, the location of the request ID depends on the call. Most methods, `client.messages.create()` among them, attach `_request_id` to the top-level object they return. Nested objects lack it, and so do messages assembled from a stream. For `client.messages.stream()`, the ID lives on the stream as `stream.request_id`, readable inside a `text` event handler or once `finalMessage()` has resolved:

```typescript
const stream = client.messages.stream({
  max_tokens: 1024,
  messages: [{ role: "user", content: "What can I swap for cilantro?" }],
  model: "claude-opus-5-6"
});
await stream.finalMessage();
console.log(stream.request_id);
```